**Q: I assumed every citation from the Claude API has the same shape, so I wrote one parser. Does it matter whether I send text files or PDFs?**

It matters, because the citation format depends on the kind of document being cited. The Claude API's citations feature, which lets Claude reference the documents behind its answers, supports three document types, each paired with its own format:

- A plain text document yields citations in the char location format.
- A PDF document yields citations in the page location format.
- A custom content document yields citations in the content block location format.

Your parser should look at each citation's `type` field before reading location details. For instance, plain text citations arrive as `char_location` and PDF citations arrive as `page_location`.